To pick a model for a screenwriting tool's continuity checker, a developer plans a bake-off: the same agent, the same script-archive server, a different newer model on each run. She needs the list of candidates first.

The agent uses the beta MCP connector in Claude Managed Agents, which reaches external tools over the Model Context Protocol (MCP). Apart from Claude 4-series models, the connector supports 14:

- Opus: `claude-opus-5-6`, `claude-opus-5-5`, `claude-opus-5`
- Sonnet: `claude-sonnet-5-6`, `claude-sonnet-5-5`, `claude-sonnet-5`
- Haiku: `claude-haiku-5-5`
- Fable: `claude-fable-5-2`, `claude-fable-5-1`, `claude-fable-5`
- Mythos: `claude-mythos-5-2`, `claude-mythos-5-1`, `claude-mythos-5`, `claude-mythos-preview`

In Python, she loops over the IDs that she wants to compare and passes each as `model` to `client.beta.agents.create`, keeping `mcp_servers` and `tools` the same for every agent.